Imagine a support chat that has run for several turns when the application decides to give Claude a system-level instruction at that point in the history. The Claude Messages API allows this on supporting models, so confirm that the chosen model is one of them first. There is no beta header to add. The instruction goes into the `messages` array as an entry with `role: "system"`, somewhere after the opening `user` message that every request requires. The feature is known as mid-conversation system messages.